`tracker-writer` is the Write-holder among the three isolated tiers of the `docket-watcher` Claude Managed Agent template in Anthropic's anthropics/claude-for-legal repository. It has the `Read`, `Write` and `Edit` tools and no connectors, and it never sees raw court filings. It produces the agent's two output files:

```
./out/docket-report-<date>.md
./out/deadlines.yaml
```